`claude_project_id` is the field in which each remote session (a session that runs in the cloud) names its project in the Claude Compliance API. Matching on it is the fallback when `GET /v1/compliance/apps/sessions/remote` rejects `project_ids[]` because a project is classic or because the named projects hold more than 5,000 sessions. The fallback does not fully replace the filter, since the list returned without `project_ids[]` leaves out some sessions.